So that people could talk with Claude, or speak their prompts aloud, in more of the languages they use, Anthropic widened language support for Claude's voice mode and dictation. The added support arrived in beta and applied to all plans. Anthropic recorded the change on December 17, 2026, in the Claude changelog, under the Voice feature and the title "More voice and dictation languages."